An agent that reads an inventory spreadsheet supplied by the host and hands back a reorder list touches two folders in Claude Managed Agents (beta). The spreadsheet reaches the agent as a Files API upload, which it can read but not alter, and it sits under `/mnt/session/uploads/`. The reorder list travels back without any upload call from the agent: the Files API picks it up once it is saved in `/mnt/session/outputs/`. That return folder is missing from self-hosted sandboxes (environments with `config: {type: "self_hosted"}`), so the automatic capture does not happen there.